`execution_identity` on the `anthropic_beta_bedrock_agent` resource of the Anthropic Terraform provider cannot be updated in place. The argument holds the IAM role that a session of a Claude Managed Agents agent on Amazon Bedrock can take when its create-session request names no role. Changing it makes Terraform replace the resource, which means destroying it and creating it again.

```terraform
execution_identity = {
  aws_role = { role_arn = "arn:aws:iam::111122223333:role/ExampleAgentRole" }
}
```